During a code review at a logistics firm, Hana reads a colleague's request that drops a departed analyst from a workspace. The request validator she maintains needs every header marked as mandatory or not, and she is unsure how to classify the one carrying a date.

That header is `anthropic-version`. On the Claude API's Delete Workspace Member endpoint (`DELETE /v1/organizations/workspaces/{workspace_id}/members/{user_id}`), which removes a user from a workspace, it is an optional string. Hana's validator should accept it without demanding it for this call. When it is sent, the value is a date-shaped string, and Anthropic's example request uses `2026-10-21`:

```bash
curl https://api.anthropic.com/v1/organizations/workspaces/$WORKSPACE_ID/members/$USER_ID \
    -X DELETE \
    -H 'anthropic-version: 2026-10-21' \
    -H "Authorization: Bearer $ANTHROPIC_API_KEY"
```

Her colleague's request includes the header with that same value, so it matches the example.